**Q: For a hard math or strategy problem, I don't want a snap reply. Can Claude slow down and work it out before answering?**

It can, through a capability called Thinking. Claude, Anthropic's AI assistant, is able either to respond near-instantly or to take time to reason first, and Thinking is the name for the ability to reason first. When a problem calls for careful analysis, Claude can work through it step by step before it gives you an answer. Your examples sit among the things Claude handles: complex cognitive tasks, mathematical problems, strategic thinking and analysis, and research.